To add a remote MCP server to Claude for Excel, PowerPoint, Word or Outlook on a third-party platform, an admin must supply only one thing: the `https` endpoint that receives each MCP request as a `POST`, given in `url`. A friendlier name for the "Connectors" menu goes in `label`; without it, the host and path of the URL appear. A static API key or other header for every request goes in `headers`. Whether users sign in with OAuth is set by `discover`. Together these fields make up an entry in the `mcp_servers` array.

```json
{ "url": "https://docs.example.com/mcp", "label": "Public docs", "discover": false }
```